**Eligibility routes for end-customer zero data retention**

Eligibility, in Claude Platform's rules for passing zero data retention (ZDR) on to your own customers ("end customers"), comes through one of two routes. The first is appearing on Anthropic's eligibility list. The second is meeting criteria that Anthropic approved in writing. Neither route works without a direct agreement between that customer and your company. The check behind these rules covers certain models only, and you must not begin serving ZDR to any customer who falls outside both routes.